A plant that cannot offer an API can almost always offer a nightly CSV, according to the Claude for Manufacturing README, because it is already producing one for somebody's spreadsheet. Scheduled exports like that are how an MES, a maintenance system, or an ERP or CAD system other than the supported ones reaches the plugin after being named at setup. If the vendor publishes an MCP server, with Limble as the example given, the user can choose to have it added. The skill that adds it is `custom-connector`.